Before wiring up a real browser, the author of a setup helper for 3D-printer firmware wants a realistic sample of Claude searching a manual's website. With the browser use tool (`browser_toolset_20260801`), one assistant turn can carry the whole search as three calls:

```json
[
  { "type": "tool_use", "id": "toolu_01D7FLrfh4GYq7yT1ULFeyMV",
    "name": "left_click", "toolset_name": "browser",
    "input": { "target": { "type": "ref", "ref": "ref_3" } } },
  { "type": "tool_use", "id": "toolu_01Ez4kLb1nQ2vXo8sJ9pWm3c",
    "name": "type", "toolset_name": "browser",
    "input": { "text": "install" } },
  { "type": "tool_use", "id": "toolu_01FkP8rTz6uYh2mNq4LsXw7v",
    "name": "key", "toolset_name": "browser",
    "input": { "text": "Enter" } }
]
```

Here `ref_3` is the search box found in an earlier page read. The application runs the calls in order and replies with a single `user` message holding three `tool_result` blocks. Each one echoes `toolset_name` and carries a brief acknowledgment, for example `Clicked element ref_3.` Enter loads a results page, so the result for `key` additionally includes a `browser_state` block reporting the tab's updated URL.